In the Claude Messages API, a `web_search` tool does two jobs. Its presence in the request's `tools` gives Claude access to real-time web content, and it holds the options for searching. `max_uses`, domain lists and `user_location` are all set on this tool. Managed Agents works differently: search is on by default in the agent toolset, and `max_uses` is not available there. A Messages API request that omits the tool cannot use web search.